An offline script compares consecutive requests from a wine-pairing recommender and marks any pair whose system prompt differs as a preserved-thinking break. The app gives each Claude model its own system prompt and routes conversations between them. Some pairs marked red work fine in production, and some marked green lose thinking.

Both errors are expected. Preserved thinking's prefix check verifies that the conversation before a replayed thinking block matches what its signature recorded, and a per-model prompt is a break when one model prefix-checks another model's blocks. With per-model prompts, a diff of a request pair can flag a pair that the API accepts and can pass one that it rejects.

Treat the script's verdict as a lead only. Confirm each routed pair by sending it to the Claude API and observing the actual result.